The `mcp_servers` block of a Messages API request is where the URLs of MCP servers are passed. When an MCP tunnel on Claude Platform (research preview) is suspected of being breached, requests must stop carrying the URLs of that tunnel's upstream MCP servers in this block. The same servers must also be removed from any Managed Agent sessions that use them. Together these two actions detach the upstream servers.